**Fetching the organization record without an ID in Python**

The endpoint GET /v1/organizations/me has the fixed word `me` in its path and no ID placeholder. Because of that shape, the matching method in the Anthropic Python SDK is called with empty parentheses. What comes back is a `BetaOrganization`. The call is part of the SDK's beta surface, and its full name is `client.beta.organization.retrieve`, with `organization` in the singular even though the URL says `organizations`.

```python
organization = client.beta.organization.retrieve()
```